"Which part do I mark, and what should the dummy message say?" asks a developer whose real-estate chat loads its long neighborhood guide before agents log in.

This startup call is a Claude API prompt cache pre-warm, a `max_tokens: 0` request that stores a prompt prefix early. The `cache_control` marker goes on the last block shared with the real request: the system prompt or the tool definitions. It does not go on the placeholder user message, and top-level automatic caching is also wrong here, since it would key the cache to the placeholder.

```json
"system": [
  {"type": "text", "text": "<neighborhood guide>", "cache_control": {"type": "ephemeral"}}
],
"messages": [{"role": "user", "content": "warmup"}]
```

Any non-whitespace string works as the placeholder. The API reads it during prefill, the prompt-processing step, but never answers it.